An IT service manager handles requests that touch three or four systems, and each one means manual hopping between tools. She wonders whether an employee could hand the whole job to an AI while a person stays involved.

Bristol Myers Squibb (BMS) was considering this, according to Anthropic's case study "Speeding up new medicine discovery." The idea was to apply Claude's most powerful available models to explore autonomous task work with a human in the loop. An employee could hand Claude a task, such as resolving an HR or IT request that spans several systems, or connecting lab notebooks and past studies to find new avenues for drug discovery. Claude would reason through which internal systems to use and how to structure the work, drawing on BMS's library of MCP integrations, its links to internal data sources. This was a possibility under consideration, not a deployed workflow.